To jump from a Claude Code conversation into the copy you just made of it, click the copy's row name. Your current session is backgrounded, as if you had pressed `←`, and agent view (research preview) brings up the copy. The clickable name sits in one line next to a state like `session running` and the session ID that `claude attach` accepts. That line is the confirmation printed by `/fork`.